**We feed an internal dashboard from the invocation metrics that come through our Bedrock streams. Will that keep working once the `anthropic` Python SDK is on 1.x?**

It won't. Those metrics arrive in the `amazon-bedrock-invocationMetrics` frame, and on 1.x the SDK skips Bedrock stream event types that it doesn't know, this frame included. Code that consumed the metrics loses them after the upgrade. The SDK asks users who depend on them to open an issue, so do that, and raise the loss with your team as a decision to make during the upgrade.

The opposite case is simpler. Any code whose only job was to filter `amazon-bedrock-invocationMetrics` frames out of the stream has nothing left to filter and can be deleted.